# Troubleshooting: Managed Agents webhooks fail verification or do not arrive

Claude Managed Agents webhooks are signed POST requests from Anthropic that report session and vault state changes. The SDK's beta method `client.beta.webhooks.unwrap()` verifies the signature and returns the parsed event.

## `unwrap()` rejects every delivery

**Check the body first.** The MAC is sensitive to the exact bytes, so `unwrap()` must receive the raw request body. Express `.json()` and Flask `.get_json()` lead to re-serialized JSON whose bytes differ. In Python with Flask, pass `request.get_data(as_text=True)` instead.

**Check the headers.** Forward them untouched, as in `headers=dict(request.headers)`.

**Check the secret.** `unwrap()` takes the endpoint's signing secret from the `ANTHROPIC_WEBHOOK_SIGNING_KEY` environment variable, which `anthropic.Anthropic()` reads in the Python SDK. Confirm that the variable is set in the process that serves the endpoint and that its value begins with `whsec_`.

## A saved request is rejected when replayed later

This is expected once enough time has passed. Besides checking the signature, `unwrap()` rejects payloads that are more than about 5 minutes old.

## The secret was never saved

The 32-byte `whsec_` secret appears a single time, at endpoint creation. Secret rotation is available in the Console under Manage -> Webhooks, the same page where endpoints are registered. No endpoint-management API exists yet, so this work is done in the Console.

## Nothing reaches the server

Compare the registered URL with the constraints. The scheme has to be HTTPS, the port has to be 443, and the hostname has to resolve publicly. A hostname known only to an internal network fails that last condition.